Reading through the types of an unfamiliar integration, a junior developer at an online tutoring startup is asked to add up how many tokens each line of a report accounts for. She sees several similarly named objects and cannot tell which one carries the quantities and which one carries the labels.

The report comes from the Claude API's beta organization analytics usage endpoint, GET `/v1/organizations/analytics/usage`, which returns token usage across a date range, broken out by dimension. The object she needs is `BetaAnalyticsUsageMetrics`, which holds the token usage of one row.

The labels live in a different object. `BetaAnalyticsUsageGroup` holds the dimension values that a row is broken out by, each null unless its dimension is in `group_by[]`. She reads each row's token usage from `BetaAnalyticsUsageMetrics` and uses `BetaAnalyticsUsageGroup` to tell what that row describes.